Dynamic tool loading, in the Claude Cookbook recipe "Tool search with embeddings" (November 24, 2025), means returning tool definitions inside tool results by way of Claude's tool search feature. Claude can therefore discover a new tool in the middle of a conversation and use it immediately. The recipe's Python code enables tool definitions in tool results by passing a beta header to `messages.create`:

```python
extra_headers={"anthropic-beta": "advanced-tool-use-2025-11-20"},
```